The baseline arm of the three-arm protocol, numbered Arm 1, requires no new eval run. The protocol validates Claude API migrations to preserved thinking, the check on models such as Claude Mythos 5.2 that compares a replayed `thinking` block with the conversation that produced it. Arm 1 stands for the harness as it is today, so its figure is the score the eval has already produced. That score counts as a clean baseline only if the runs behind it received no 400 errors from the preserved-thinking check.